**A resumed turn can outgrow its token and time settings**

One call in the Anthropic Python SDK may return more output than its `max_tokens`, or last longer than its `timeout`, if automatic resuming is on. The reason is that the call is made of an initial request plus continuation requests, and both settings are applied request by request instead of across the turn. The component that sends those continuations is `BetaAutoResumeMiddleware`.

Error handling around the call should also account for the later requests, since a failed resume request has its error raised from the call.